A retired engineer who manages her own savings wants to ask Claude how a share price today compares with where it stood several years ago. For that she needs current figures and past figures from one place.

FMP, a plugin listed in the Claude marketplace on claude.com, is built for this kind of need. Its listing sums it up as "Comprehensive financial market data," and it supplies both real-time and historical financial data. The data arrives through a suite of tools, among them `quote` and `chart`. Because FMP offers present and past data together, it fits both halves of her question.

To get it, she opens the listing at https://claude.com/marketplace/plugins/fmp and selects "Add to Claude," which opens in a new tab.